Olivia added a `/ping` command to her Claude Code mod to ask another session for a status. She wrapped the send in `try` and `catch`, yet undelivered messages went unnoticed.

`$.session.send` resolves whether or not delivery happened. Once the message is queued it gives `{ isDelivered: true }`, and when nothing was delivered it gives `{ isDelivered: false, reason }`. The result is what to check. With `ping` already registered as a command:

```javascript
on('command.run', { command: 'ping' }, async ($, e) => {
  const sent = await $.session.send({ to: { sessionId: e.args }, text: 'Status? One line.' })
  if (!sent.isDelivered) $.ui.toast('Not delivered: ' + sent.reason)
  return {}
})
```

Here `e.args` is the session id typed after `/ping`. On success nothing appears in Olivia's session, because `{}` prints nothing, and the other session's Claude reads the text. On failure a toast notification shows the reason.